**Can a token go in the repo next to the agent files?**

Not in the vault definition. When Managed Agents resources are tracked as files and synced by the Anthropic CLI's `ant apply` (version 2.18.0 or newer), credentials stay out of the vault file entirely. What gets committed describes only the vault as a container: a `display_name`, with metadata as the one addition. That short file is `vaults/team.yaml`, or another name in the `vaults/` directory.